**`mcp-publisher status` with a version number**

Given a server name followed by a version, `mcp-publisher status --status deleted` deletes that one version from the Model Context Protocol (MCP) Registry, which is currently in preview. This command deletes version `1.0.0` of `io.github.my-username/my-server`:

```bash
mcp-publisher status --status deleted --message "No longer maintained" \
  io.github.my-username/my-server 1.0.0
```

Deletion here means that the version gets the `deleted` status. Its metadata is hidden from discovery and stays in the registry's historical record.